An IT administrator gets a ticket: a new analyst messages Claude privately in Slack and gets no help. With Claude Tag (Claude in Slack, on Team and Enterprise plans) enabled for the organization, one-to-one direct messages work only when four conditions all hold, so he checks each one:

1. `Allow direct messages` is on, on the Claude Tag page.
2. The analyst has connected a Claude account or, in a workspace where Claude Tag is on, is a full workspace member (not a Slack guest) still within the limited time the organization pays for.
3. `Who can tag Claude`, also on the Claude Tag page, includes her. That setting applies to DMs too.
4. On Slack Enterprise Grid only, her home workspace is paired.

A single failed condition is enough to stop her DMs from working.